A product manager returns from a week away with three jobs waiting: a proposal owed to a client, a month of user interviews to digest, and several team meetings that she missed. She doesn't know how to phrase these requests to Claude.

The Claude marketplace listing for Grain, which captures and transcribes meetings, gives an example prompt for each job. For the proposal: "Draft a proposal for AcmeCo using context from every call we've had with them." For the research: "What pain points came up most across our user interviews this month?" For catching up: "Summarize the team meetings I missed this week and flag anything I should weigh in on." She can swap in her client's name for AcmeCo. According to the listing, Claude uses the transcripts, notes and enriched context that Grain builds from meetings.